Legacy ZDR matters to Claude Managed Agents (beta) in a single case. ZDR stands for zero data retention, and Managed Agents is not eligible for it. That rule includes workflow runs, which are executions of programs that an agent writes to run many agents. The only listed exception is self-hosted Managed Agents under Legacy ZDR. The exception concerns ZDR alone, and none is listed for HIPAA.